StubHub, the live event ticket marketplace, shortened its customer wait times after adopting Claude for customer support. Anthropic's case study of StubHub reports that waits which had run over 20 minutes dropped to near-instant responses. The case study lists this change among StubHub's key results with Claude on the Claude Platform, alongside lower customer service costs.